**Q: All our self-hosted Claude Managed Agents servers were down for several hours overnight. I expected the missed scheduled runs to be queued and replayed once we came back. Why didn't that happen?**

There is no replay of the full backlog. After an outage in which every server is down, only the latest missed run of a schedule starts, and it starts only if it is less than an hour late. Earlier missed runs are skipped, and so is the latest one when it misses that window. A nightly run that was due three hours before recovery, for instance, doesn't start.

To find what was skipped, search the server's log for this text:

```
skipped a deployment's scheduled runs
```

If you still need the work done, the creator of the scheduled deployment can run it manually.